Sofia opens a pull request from her telemetry-server migration and finds three ways of reading files, two string conventions and a library nobody approved. Each choice was reasonable alone, and together they do not fit.

Section 1, "Ecosystem adoption," of the Claude Code Migration Kit's `templates/RULEBOOK.md` exists to prevent this. The target ecosystem will offer idiomatic alternatives for everything, so the team decides once which are adopted and which are banned. Otherwise every agent decides differently and the codebase becomes "a museum of styles." A table records the decision and the reason for each area: async model, standard library I/O, string/bytes policy, third-party dependencies and error model (which points to Section 2). The suggested default for third-party dependencies is none, unless a rule names the crate or package. Sofia fills in the table before the next batch.